**Limiting how long Claude keeps an organization's chats and projects**

An organization that wants to decide how long Claude holds on to its conversation and project data can do so as an Enterprise plan customer. Without a chosen period, that data stays indefinitely; with one, chats and projects are removed for good when their time runs out. The Claude Enterprise feature that provides this choice is called custom data retention controls, and an Owner or Primary Owner configures it.